**We're moving a service that calls Claude from Kubernetes onto a virtual machine. What takes the place of the spiffe-helper sidecar container?**

The same tool, deployed differently. On VMs and bare-metal hosts, run spiffe-helper as a system service alongside the workload, and point both at a shared directory.

Its job in Workload Identity Federation for the Claude API doesn't change: it connects to the SPIRE Agent socket, fetches a JWT-SVID (SPIRE's signed workload identity token) for the audience `https://api.anthropic.com`, writes it to a file, and refetches it before expiry. The helper writes that file under its `cert_dir` setting, so set `cert_dir` to the directory your workload uses. The shared directory fills the role that the shared `emptyDir` volume had in the pod.